`Subscribe(userId)` ties a normal video element, the kind used for a specific participant, to a user in a Zoom Meeting SDK Custom UI app. The Zoom plugin's Windows example in anthropics/knowledge-work-plugins says normal elements need this call and show nothing without it. In the example's gallery loop, each `INormalVideoRenderElement` is subscribed before its resolution is set and it is shown.

```cpp
pNormal->Subscribe(userId);
pNormal->SetResolution(VideoRenderResolution_360p);
pNormal->Show();
```